**Q: Since enabling EFS on a workspace, some requests come back as 400. I assumed a 400 meant our payload was malformed. How do I tell whether it's about approval?**

Read `error.details.error_code` in the error response. In a Claude Platform workspace with Enterprise Frontier Safeguards (EFS) on, Anthropic can refuse a request with a 400 status for approval reasons. An approval refusal carries one of three codes in that field:

```
storage_not_approved
human_review_exemption_not_approved
access_transparency_not_approved
```

When you see one of them, check whether the request carries an approved user profile ID, whether it's one of your own requests sent through that workspace, and whether the customer's `storage` or `human_review_exemption` feature is still `inactive`. The code `access_transparency_not_approved` can also come from your workspace without EFS.